Suppose an agent in Claude Managed Agents has just kicked off a deploy that needs several minutes, and you ask it to write the release note during the wait. Under the default behavior nothing happens until the deploy is over, because an ordinary tool call blocks the agent until its result comes back. Letting the agent reply and carry on with other tasks while such calls are in progress is the job of async tools, a beta feature.